**I'm new to this. I assumed we'd enable HIPAA now and decide about the "unified" option later. Is that how it works?**

They aren't separate decisions for a first-time organization. When the Primary Owner of a Claude Enterprise organization enables HIPAA for the first time, the unified HIPAA configuration is applied in that same step. It's the organization setting that covers chat, local Claude Code and Cowork, and several cloud features under your Business Associate Agreement (BAA) with Anthropic.

Enabling HIPAA can't be undone from organization settings. Download and review the BAA and the Implementation Guide before the Primary Owner enables it.